**Q: When would I actually need to restore a database backup on self-hosted Claude Managed Agents? Is it only for failed upgrades?**

A rollback is the typical trigger. If you roll back an upgrade of self-hosted Claude Managed Agents and the old release refuses to work with the database that the upgrade migrated, you need a restore. The procedure swaps your deployment's database for the backup and then starts the release that the backup was taken from.

Upgrades aren't the only case, though. You can restore while staying on the same release. The restore steps talk about an "old" release and a "new" release, and when you aren't changing versions, you read both words as the release you're currently running.